**Frustrated customers keep getting labeled by their mood rather than their problem. What should I add to the prompt? Running `claude-haiku-5-5` on the Claude API.**

This is a known edge case in ticket routing. When customers express dissatisfaction, Claude might prioritize addressing the emotion over solving the underlying problem, which fits what your `claude-haiku-5-5` classifier is doing. The fix is to give directions on when customer sentiment should be prioritized and when it shouldn't. If sentiment should play no part in routing, add an instruction like this to your classification prompt:

```text
Ignore all customer emotions. Focus only on analyzing the intent of the customer's request and what information the customer might be asking for.
```

Where sentiment does matter for some tickets, state when it takes priority instead.